Under Linked billing, a Claude API beta in which a customer's Claude organization pays for an app's usage, three customer actions take place on Anthropic's pages: approving the app, setting its spend cap and unlinking it. None of them happens in the developer's product, so engineers need to plan for what their app can't see. Once linked, the customer changes the cap or unlinks the app on the Linked platforms page, https://platform.claude.com/keys/linked-platforms.